Hobbyists log water-test readings in an aquarium app, and Claude comments on each entry. The comments arrive as small essays, even when the tank is fine, and visible output is the biggest part of the Claude API bill. The developer's first idea was to cut `max_tokens` sharply.

The main control is to specify the output shape with an example in the prompt:

```
Reading to watch: nitrate
Action: change part of the water this week
```

`max_tokens` stays as a backstop for responses that run long anyway. For healthy tanks, a stop-sequence sentinel gives Claude an early exit. The prompt tells Claude to write a marker such as `TANK_OK` when there is nothing to report, and the application sets that marker as a stop sequence so the response ends there.